**Q: As I understand it, an agent using OneSignal through Claude can make new audience segments and templates as well as read existing ones. Have I got that right?**

You have. Among the tools of the OneSignal MCP server, the connector for OneSignal's customer engagement platform in the Claude marketplace, are `create_segment` and `create_template`. Segments have three tools in all: `create_segment`, `get_segment`, and `list_segments`. Templates have two, `create_template` and `get_template`. The same tool list has `list_messages` for messages, plus `list_apps` and `get_app_channel_availability` for apps. Segments, messages, and templates are also among the things that the marketplace listing says AI agents can explore through the server.